Someone building a chatbot for flat-pack furniture assembly has no preference about where the model does its work and wants to pay the normal rate. She asks which location setting to add to her calls on Claude Platform on AWS, where Anthropic runs Claude and AWS handles access and billing.

The Global inference geography fits, and she may not need to add anything. Global uses standard pricing and lets inference route to any Anthropic-operated data center worldwide. A request that omits the `inference_geo` parameter gets `global` as long as its workspace has no `default_inference_geo` configured.

That condition is the one thing to check. If the workspace does have a `default_inference_geo`, requests without `inference_geo` use that default instead. The other geography, US, keeps inference within US data centers and carries a 1.1x pricing multiplier.